# Analysts, Deal Teams and Private-Markets Teams: What Each Asks of Claude

Anthropic's guide "The AI investment firm" describes analysts and deal teams alike working with Claude as the first reader of their coverage universe. That shared reading spans data rooms, expert calls, broker notes, transcripts, filings and the research history of the firm itself. The requests that the guide gives as examples differ by team.

| Team | Example requests | Starting material named |
|---|---|---|
| Analysts | Roll a coverage model forward | The 10-Q (a quarterly filing) |
| Analysts | Rebuild a hard-coded sheet as live formulas | A broker's sheet |
| Analysts | Add a sensitivity tab | Not specified |
| Deal teams | Build leveraged-buyout models, credit models or cap tables | Confidential information memorandums (CIMs) and data rooms |
| Private-markets teams | Get up to speed on a new investment; track portfolio performance | Not specified |

The analyst examples mostly begin from a workbook that already exists. A coverage model is carried forward, a broker's typed-in numbers become formulas, or a tab is added. The deal-team examples start from deal documents instead, with Claude building the model or cap table out of a CIM and a data room.

Both sets of modeling requests belong to the same use case, updating and building models in Excel, and the guide describes one working method for it: Claude edits workbooks directly, and each answer comes with citations to the cells that support it.

The private-markets requests appear under a different use case, researching the team's archives. There the teams ask Claude to bring them up to speed on a new investment and to track how the portfolio is performing.